**How to Troubleshoot Zoom Video SDK BYOS**

BYOS (Bring Your Own Storage) is a Zoom Video SDK feature that saves cloud recordings directly to your Amazon S3 bucket. When recordings do not arrive as expected, the BYOS guide in the partner-built Zoom plugin of Anthropic's knowledge-work-plugins repository offers a check in the Zoom portal, a check in AWS, and a list of known causes.

**1. Verify the storage location.** In the Zoom portal, click **Manage Storage**, then click the **ellipsis** → **Verify**. This one action tests three things: the region, the bucket, and the credentials.

**2. Check AWS CloudTrail.** Look for errors on `AssumeRole` or `PutObject` events. The guide's example command looks up `AssumeRole` events:

```bash
aws cloudtrail lookup-events \
  --lookup-attributes AttributeKey=EventName,AttributeValue=AssumeRole
```

**3. Match the symptom to its cause.** Two of the common issues in the guide concern settings that the Verify action tests.

- *Upload fails.* The listed cause is invalid credentials. BYOS authenticates to AWS with either an access key or an IAM role, so the fix is to verify the access key or the IAM role.
- *Bucket not found.* The listed cause is a wrong region or a wrong bucket name. The fix is to confirm that the bucket name and the region both match exactly.

To test a configuration from end to end, the guide's setup steps have you record a Video SDK session and confirm that the recordings appear in the bucket, where BYOS stores them under this path:

```
Buckets/{bucketName}/cmr/byos/{YYYY}/{MM}/{DD}/{GUID}/cmr_byos/
```